**`ComponentProps<T>` in the Claude Agent SDK email agent demo**

`ComponentProps<T = unknown>` is the TypeScript props type for React components in the undated UI state specification proposed for the Claude Agent SDK email agent demo. It has two members. The first, `state`, holds the UI state (persistent structured data) typed as `T`. The second, `onAction`, is a callback taking an `actionId` string and a `params` record, and it lets the component trigger an action with parameters. The callback returns `void`.

```typescript
interface ComponentProps<T = unknown> {
  state: T;
  onAction: (actionId: string, params: Record<string, unknown>) => void;
}
```